A developer is writing a log-analysis daemon in Rust and wants Claude to explain unusual entries, using the company's Azure account. She has searched for a separate Azure-specific crate from Anthropic and is unsure what to add.

In Rust, support for Claude in Microsoft Foundry comes from the `anthropic` crate with its `foundry` feature enabled. She installs it together with `tokio`, turning on that crate's `macros` and `rt-multi-thread` features:

```bash
cargo add anthropic --features foundry
cargo add tokio --features macros,rt-multi-thread
```

If the daemon authenticates with Microsoft Entra ID, three more crates join the project: `anyhow`, `azure_core` and `azure_identity`. A single command adds them:

```bash
cargo add anyhow azure_core azure_identity
```

The first two commands are the base Rust installation for Foundry, and the last one is the addition for Entra ID.